Permissive mode must never be written to `allowlist.yaml` without explicit user consent, and Claude is told always to confirm the mode chosen. Permissive flags unknown skill sources and asks before installing, whereas restrictive refuses them until they are added. The suggested default follows from team size, asked as solo, small team (2-5) or large legal department. Midsize, large, in-house and government users default to restrictive, and solo or small teams default to permissive. These rules are in the cold-start-interview skill of the Legal Builder Hub plugin, anthropics/claude-for-legal.